Studying an antibody bound to its target, Emeka wanted each chain in a distinct color, and he kept losing the exact angle that showed the binding site whenever he rotated the model.

The protein viewer in Claude Science covers both. With the protein opened from his chat on a computer, Emeka selects **Properties** to change the style or color of its chains. Once he finds the angle he likes, he selects **Scenes** and then **Save scene**, which stores that view so he can return to it as he keeps exploring. Saved scenes don't last, though. They are temporary, and reloading the page erases them, so Emeka avoids refreshing the page until he has finished with the views he saved.